**Claude apps gateway: `CLAUDE_GATEWAY_ALLOW_LOOPBACK`**

Claude apps gateway's SSRF (server-side request forgery) guard blocks loopback addresses by default. This variable in the gateway's environment changes that:

```
CLAUDE_GATEWAY_ALLOW_LOOPBACK=1
```

It relaxes the loopback block for every operator-configured URL. It also skips the boot-time warning that checks whether the pod can reach the cloud metadata endpoint. Allow loopback only when the gateway must reach something there, such as a local-development identity provider or a sidecar OTLP collector on `localhost`. For the collector, prefer giving it its own internal address.